Two styles can populate a value object like `Base64ImageSource` in the Anthropic PHP SDK. One is the builder style, where an instance is created and a field is then set through a method:

```php
(new Base64ImageSource())->withData('U3RhaW5sZXNzIHJvY2tz')
```

The other passes fields as named parameters in a single static call, with `...` marking further arguments here:

```php
Base64ImageSource::with(data: 'U3RhaW5sZXNzIHJvY2tz', ...)
```

Both are supported, and the recommended one is the second, the static `with` constructor.